**Platform Zero Data Retention terms**

The Platform Zero Data Retention terms are the terms a company must accept before it gets Anthropic's eligibility list, which is used to check which of the company's own customers (end customers) qualify for zero data retention (ZDR) on Claude Platform. Acceptance happens under **Programs** in the Verification Portal. The person who accepts is an admin of the organization that creates the company's user profiles.